If an organization would rather pay for Claude Code through API-based billing, it sets up access through the Claude Console. A new Console account works, and so does one the organization already has. To bring people in, an admin can set up SSO (single sign-on), or can go to platform.claude.com/settings/members, which is the Members page, and click **Invite to organization** to invite users in bulk.